A staff engineer doubts that automated comments on her team's changes will be worth reading, and she asks what people who have compared such tools thought. Fabio Rapposelli, Chief Technology Officer of the Italian payment network Satispay, gave his verdict in Anthropic's case study. He was describing Satispay's 30-day evaluation in mid-2025 of Claude Code against another AI coding tool. "Claude Code's output, both the code it wrote and the reviews it produced, was considered best across the board," he said. On review in particular, he added: "Claude's reviews caught real issues, with real explanations, at a quality our engineers recognized as genuinely useful." These are Rapposelli's judgments about Satispay's own test on real tickets in its Java and Spring services.